A contributor to anthropics/claude-code-action had been told by community leaders, after an ugly exchange, to stay away from the other person for a set time. She thought a direct message on social media might smooth things over.

That message would break the terms. She had received a Warning, level 2 of four in the Code of Conduct for Anthropic's Claude Code Action, which applies to a violation through a single incident or series of actions. The consequence is a warning with consequences for continued behavior, plus no interaction with the people involved for a specified period of time. The restriction includes unsolicited interaction with those enforcing the Code of Conduct, and it covers community spaces as well as external channels like social media. Violating these terms may lead to a temporary or permanent ban.